Sign-ins that can't renew themselves got three improvements for third-party (3P) deployments in Claude Desktop v18.19841.1 (2026-12-01). The notice at the bottom of the window stays until the user signs in. A turn on an SSH host or in WSL can wait up to four minutes for an identity provider sign-in. Work left running on SSH hosts reconnects after the user signs in at launch.